# Choosing a Claude Code mode for the Champion Kit plugin

Champion Kit is a Claude Code plugin whose commands read your repository and sometimes write files. Two different things can pause an action: the plugin's own instructions, and the prompts that Claude Code raises depending on the mode. This guide follows the plugin's README.

**What the plugin asks in its own right.** A command such as `/champion-kit:hackathon`, typed alone, announces in one line what it will make, looks at the repository for sensible defaults and puts a few questions to you one at a time. Answering "go" takes the defaults, and answers typed after the command shorten the questioning. Your own yes is still needed for reading git history, issues, chat or session transcripts, for creating a calendar event, and for writing any file. The instructions say to ask before writing a `CLAUDE.md` line, a skill or `ai-maturity-report.html`, for example.

**Which mode to pick.**

- **You want a prompt for every write:** use Manual mode (`default`). Claude Code also asks in this mode before any tool, including the plugin's read-only helper agent `repo-scout`, reads a file outside your working directories, such as `~/.ssh`.
- **You can rely on the plugin's instructions for writes:** accept-edits mode is allowed. It keeps the prompt for reads outside your working directories, but Claude Code itself won't stop a file write.
- **You are in auto mode:** switch out of it. It can skip the prompt for outside reads, and Claude Code itself won't stop a write.
- **You are in bypass-permissions mode:** switch out of it too, because it can skip the same read prompt.